**Two at 720p, one at 1080p**

At most two 720p subscriptions can run at once in an app built on the Zoom Video SDK for Web, and only one video can be rendered at 1080p at a time. A layout with three participants therefore cannot subscribe to all three at 720p simultaneously. The Zoom plugin's Video SDK Web reference, part of anthropics/knowledge-work-plugins, states these two numbers as the SDK's "Concurrent HD limits".